After a typo in a server address, a marketing agency's developer sees his agent connect to a tool server without signing in. He tries to correct the address on the stored login, and also wonders which login applies when two of his collections cover the same server.

These are the runtime rules for vaults, the credential stores in Claude Managed Agents. An MCP server with no matching credential gets an unauthenticated connection, which explains what he saw. When several vaults match, the first matching vault wins.

He cannot edit the typo in place. Credential keys (`mcp_server_url` for MCP credentials, `secret_name` for environment variables) are immutable, so he archives the credential and recreates it with the right address. Each key must be unique within a vault, and a vault holds at most 20 credentials.